The head of commercial strategy at a mid-sized biotech is comparing consulting firms for an AI project that touches several departments. He wants to know how each firm thinks about AI and which teams its work covers.

PwC sets out its position on Anthropic's Claude for Life Science Teams page. The firm says it pairs its deep sector insight with Claude's "agentic intelligence" to reimagine how three kinds of teams operate: clinical, regulatory and commercial. On outlook, PwC says that responsible AI is more than a technology opportunity and calls it "a trust imperative." It also describes the joint work with Claude as going past streamlining processes to elevating quality, accelerating discovery and building systems "where confidence scales alongside innovation." For his comparison, these are PwC's statements about its own approach.